# Troubleshooting the Zoom Meeting SDK for Web: Symptom, Cause, Action

The entries below follow the browser support reference in the Zoom plugin, a partner-built Claude plugin for Zoom integrations in the anthropics/knowledge-work-plugins repository.

**The console shows `CompileError: WebAssembly.instantiate(): Refused to compile...`.** Look at the site's Content Security Policy. Its `script-src` directive needs `'unsafe-eval'`, or `'wasm-unsafe-eval'` if the browser supports that value.

**A user has trouble in Firefox on an Android phone.** That browser uses the GeckoView engine and is not supported. Most Android browsers are Chromium-based, and for those the Android OS version and Chrome version decide features. Full support begins at Android 10, and 720p in landscape mode begins at Chrome 112.

**WebRTC video is missing.** Firefox is marked unsupported for it. The supported combinations are Chrome on Windows, macOS, Android, iOS and ChromeOS, Edge on Windows, and Safari on macOS and iOS (WebKit-based browsers). On Android, hardware variations mean that certain device models have limitations of their own.

**A Safari user cannot share a screen.** Find out which view the app uses. Component View supports sending a share from Safari. Client View requires both Safari 17+ and macOS 14 Sonoma+.

**A Safari user has no 25-video Gallery View.** Three versions must be checked: Safari 17.0 or later, macOS Sonoma, and SDK v2.18.0 or later.

**End-to-end encryption (E2EE) or being remote controlled is unavailable.** Switching browsers does not help, because neither is supported on Chrome, Firefox, Safari, Edge, iOS/iPadOS or Android. The encryption that all six platforms do support is TLS 1.2 + AES-GCM.